Ideas that an executive never has time to explore can be handed to Claude for investigation, which is how one media agency CTO described his own practice in Anthropic's customer story on his company. "Now I can write the idea down in Cowork, and Claude will go investigate, build me a document, and I have all the information I need," he said. The speaker was Ben Vincent of Brainlabs, and the tool he treats as his ideation tool is Claude Cowork.